The credential your back end has at hand helps decide how to unlink a Linked billing customer in the Claude Platform OAuth beta. With your app's client authentication, you call `auth.claude.com`, send no beta header, and may end either a single connection or all of your app's connections on the profile. That route is the revocation request. With your operator service account, you call `api.anthropic.com`, include the `user-profiles-search-2026-08-30` beta header, and always end all of your app's connections on the profile. That route is the unlink endpoint.